# Caution sheet: using the Verification Portal before adopting Enterprise Frontier Safeguards

Routine actions in the Verification Portal (portal.anthropic.com) can have lasting effects for Enterprise Frontier Safeguards (EFS), which is in beta on Claude Platform. Creating or linking an organization there usually includes confirming that it doesn't process protected health information (PHI). Anthropic stores that confirmation as a no-PHI record.

**What the record does**

- It excludes PHI from the entire organization. A separate workspace isn't enough, and PHI workloads need an organization that doesn't get EFS.
- It stops the organization from turning on HIPAA readiness.
- It can be removed by Anthropic support only. Removal can end the organization's EFS access and cause its API requests to fail.

**Who must take extra care**

The risk is specific for a company that has both a Business Associate Agreement (BAA) and Legacy Zero Data Retention (ZDR). Its current organization might already hold PHI, so the record has to stay off that organization. Three actions are ruled out for it:

1. Answering **No** to its PHI question.
2. Linking it from another organization.
3. Requesting the record.

**What such a company does instead**

EFS runs in a new organization, and the company contacts its Anthropic account team about that organization before accepting the terms. The home for PHI workloads depends on the BAA. If coverage relies on Legacy ZDR, they run in the Legacy ZDR workspace, inside an organization that has no record. If coverage doesn't rely on it, they run in a separate organization with HIPAA readiness turned on.